**Looking up one role in a Claude Enterprise organization**

An administrator who knows the ID of an RBAC (role-based access control) Role and wants that one role's record can fetch it through the Claude API, provided the organization is a Claude Enterprise organization. No other kind of organization has access to the RBAC Roles API. The lookup is a GET request to `/v1/organizations/rbac_roles/{rbac_role_id}`, with the known ID filling the placeholder. The beta endpoint that does this is named Get RBAC Role.